**Q: I keep seeing both `api://<APP_ID>` and plain `<APP_ID>` in Azure-to-Claude federation setups. Which goes where?**

Both refer to one thing, the Microsoft Entra app registration that represents the Claude API audience. With v2.0 tokens, each side uses a different form.

When your workload asks Azure for its managed identity token, the `resource` value carries the prefix: `api://<APP_ID>`. The issued token's `aud` claim holds only the registration's client ID, so the Anthropic federation rule takes the bare GUID:

```json
"audience": "<APP_ID>"
```

The rule's `audience` must equal `aud` exactly. Decode a real token and copy the value from it. If the token's `ver` claim reads `1.0`, claim names and values differ from the above.